A handler that branches on the outer `type` of a Claude Managed Agents webhook finds only `"event"` there, so a case for `session.status_idled` does not match. The specific kind of event is stored in `data.type`. With the Anthropic Python SDK, where `event` is the parsed result of `client.beta.webhooks.unwrap()`, the branching looks like this (`notify_user` and `alert_oncall` are the application's own functions):

```python
data = event.data
match data.type:
    case "session.status_idled":
        session = client.beta.sessions.retrieve(data.session_id)
        notify_user(session)
    case "vault_credential.refresh_failed":
        alert_oncall(data.vault_credential_id)
```